To come out of AI-assisted study with stronger knowledge and critical thinking instead of weaker, a student keeps control of the learning and lets the AI supply challenge and support. In sports terms, the AI is the coach and does not come on as a substitute player. This principle is a key takeaway of "AI as a learning partner", a lesson in Claude Academy's AI Fluency for Students course.